The Ordinal connector for Claude can pull analytics from Ordinal, which its Claude marketplace listing describes as the LinkedIn-first social media platform for B2B teams. The listing names three kinds of analytics: post performance, follower growth and LinkedIn account trends. One of the connector's listed tools is `ordinal_get_analytics`.